An inside sales rep gets a reply from someone she doesn't recognize and has ten minutes to work out who this is and whether the lead is warm. The `contact-research` skill in the Common Room plugin is built for that lookup. She can give Claude an email address, or a name together with a company, using phrases such as "look up [email]" or "is [name] a warm lead."

The skill returns the person's identity, CRM fields, scores, website visits, activity history, Spark analyses and conversation starters. Spark is one of the research sources that the plugin's README lists for its outputs.

If the person is not yet in Common Room, the skill finds them in Prospector by name and company, so she should have both details ready for an unfamiliar contact.